A sandbox that contains only a placeholder can still run commands that reach a service needing a real secret. Self-hosted Claude Managed Agents does this with environment variable credentials, where the egress gateway inserts the true value into the agent's requests. Storage for vault credentials is a separate matter: the server places those in a secret manager, and the supported choices are Azure Key Vault, HashiCorp Vault, Google Cloud Secret Manager, and AWS Secrets Manager.